**Standard data retention for end customers who aren't eligible**

Standard data retention is what a company on Claude Platform must use for any of its own customers ("end customers") who aren't eligible for zero data retention (ZDR). The rule is tied to the end-customer eligibility check, which applies only to certain models. On each model that the check covers, an end customer who isn't eligible is served under standard data retention, not ZDR.